How much earlier reasoning should stay in a Claude prompt? On the Claude API the answer can be a positive number of recent assistant turns or everything. A number is written as `{type: "thinking_turns", value: N}` with N above 0, and everything is written as the string `"all"`. When the strategy is present and neither form is given, the value is `{type: "thinking_turns", value: 1}`. The setting that takes these values is `keep`, the sole option of thinking block clearing (`clear_thinking_20251015`), a context editing strategy in beta under the header `context-management-2025-06-27`.